**What does `refused inner TLS handshake` in our `mcp-proxy` log mean? It's a Claude Enterprise MCP tunnel.**

It's one of two messages the tunnel's proxy writes when the TLS handshake between Anthropic and the proxy fails. The other is `tls handshake failed`. Seeing either one places the failure at the second of three points you check for a failed request: after the tunnel client's connection to Anthropic and before the proxy's routing to your MCP server. To read recent proxy output on Docker Compose, run this from the deployment directory and look for both strings:

```bash
docker compose logs --since 15m mcp-proxy
```